**A colleague told me that cloud platforms always get a trimmed model list for preserved thinking. Do any of them have the full set?**

Several do. Amazon Bedrock (bedrock-runtime), Claude Models on Google Cloud (Google managed), and Microsoft Foundry (hosted on Anthropic) each make preserved thinking available through the Messages API on all nine supported models. Those are Claude Fable 5.2, Claude Mythos 5.2, Claude Fable 5.1, Claude Mythos 5.1, Claude Opus 5.6, Claude Opus 5.5, Claude Sonnet 5.6, Claude Sonnet 5.5, and Claude Haiku 5.5.

Preserved thinking decides which thinking blocks from previous turns Claude can use when you resend them. On these three platforms it is listed for the Messages API only, not for Managed Agents.